At its default value of 150,000 tokens, the compaction trigger does not keep Claude Haiku 5.5 prompts under 100,000 tokens, the size above which long context prices apply. The trigger sets how large a Messages API prompt grows before the conversation is summarized. Each session in Anthropic's October 21, 2026 test had a 5,000-token system prompt and added 10,000 tokens of filler with every user turn. With the default in place, 15 of a session's 45 replies had prompts over 100,000 tokens.